LlamaIndex's `SubQuestionQueryEngine` answers each generated sub-question separately, and the sub-answers can interpret the same word differently. In the Claude Cookbook notebook "SubQuestionQueryEngine" (March 1, 2024), written in Python with Claude Opus 5.5 as the configured model, the query was "Compare the investments made by Uber and Lyft". One Uber answer listed qualitative business investments: incentives, market expansion, research and development, marketing, hiring and new products. The other three answers gave financial figures covering items such as securities purchases, term deposits, acquisitions and net cash from investing activities.